# Where Claude for Legal agents stop: questions and answers

Anthropic's Claude for Legal repository states that every plugin output is a draft for attorney review, with "explicit gates before anything is filed, sent, or relied on." Several agents carry a more specific limit.

**Does the Policy Redrafter change policy documents?**
No. This `regulatory-legal` agent, run with `/regulatory-legal:policy-redraft`, marks up a redraft that closes a gap. The markup is a proposal for the policy owner to review and is not a direct edit to source documents.

**Is the FTO Triager's output an opinion?**
It is not. The FTO (freedom to operate) Triager in `ip-legal`, at `/ip-legal:fto-triage`, offers a structured first look at potentially blocking patents, described as "triage, not an opinion."

**Will the Infringement Triager decide whether infringement occurred?**
The agent at `/ip-legal:infringement-triage` triages trademark, copyright, patent and trade secret matters and returns "factors, not a finding."

**How far does the Privilege Log Reviewer go?**
In `litigation-legal`, `/litigation-legal:privilege-log-review` is a first-pass review. It makes the obvious calls and flags items for attorney review.

**What stands between a drafted demand and its sending?**
The Demand Letter Drafter (`/litigation-legal:demand-draft`) includes a send gate, and it drafts with awareness of FRE 408 (Federal Rule of Evidence 408). It is one of three demand agents in `litigation-legal`. Demand Intake (`/litigation-legal:demand-intake`) collects context before drafting on parties, facts, basis, leverage and privilege. Demand Received Triage (`/litigation-legal:demand-received`) takes an inbound demand and provides options, a portfolio cross-check and a handoff.